**`--json` for `claude plugin` and `claude auth status`**

The `--json` flag reached five more plugin subcommands in Claude Code 2.1.268 (September 10, 2026): `claude plugin install`, `uninstall`, `update`, `enable` and `disable`. The release also extended two existing JSON outputs. Each row of `claude plugin list --json` gained `errorDetails` and `noteDetails`, and `claude auth status --json` gained `configDirectory`.

```
claude plugin list --json
claude auth status --json
```